To watch the HTTP traffic between your code and the Claude API, have the Anthropic TypeScript SDK log each request and response, including headers and most bodies. Some headers tied to authentication, for example `authorization` and `x-api-key`, come out redacted. That protection doesn't extend to the bodies, so anything sensitive in them might still turn up in the output. The log level that produces this detail is `'debug'`, which you can select through the `logLevel` client option.

```typescript
const client = new Anthropic({ logLevel: "debug" }); // logs HTTP requests and responses
```